The owner of a small fabrication business wonders why a quoting tool would spend effort on delivery timing when his estimators are judged mostly on price.

The `date-and-load.md` reference in the quote-build skill of Anthropic's Claude for Manufacturing plugin makes the argument directly. "A price that is right and a date that is wrong is a bad quote," it says, because the date is frequently the thing the customer actually cares about. It also counts the cost. In its view, quoting a date the shop cannot hit loses a customer twice. The first loss comes when the job is late. The second comes when the customer remembers it during the next RFQ, the request for a quote on later work. For that reason the skill has Claude check the requested date against the planning or schedule export.